An on-call engineer gets an alert that the team's AI assistant failed while fetching a Zoom recording, and the log shows only that the call came back with an error. Before changing anything, he wants to know where the problem arose.

The zoom-mcp skill in the Zoom plugin for Claude (anthropics/knowledge-work-plugins) says failures with the Zoom MCP server can happen at two layers. The first is the Model Context Protocol (MCP) layer itself, with error codes `-32001`, `-32602` and `-32603`. The second consists of underlying Zoom API-style permission or resource failures, which are surfaced through the MCP response. Since that second kind also arrives in the MCP response, he reads its contents to tell a protocol code from a Zoom permission or resource failure. For details, the skill points to its file `references/error-codes.md`.